**Q: If I grab the browser from Claude Duet and fill something in by hand, can Claude watch?**

Not while you are working. When you take control of Claude Duet's browser, Claude doesn't see the page. The moment to be aware of is the handoff. Anthropic warns that when you give control back, Claude may be able to see what's on the page at that point, including anything left in a form. Text you typed into a field and left there could therefore become visible to it. Taking control of the browser is one of the features Anthropic added after Claude Duet's October 2026 launch in research preview, and described in its December 10, 2026 update.